**Where a `permission_policy` entry goes**

A `permission_policy` entry, which requires approval for a custom tool or blocks it, belongs in a `tools` array on the config object that `createSdkMcpServer()` returns. It does not belong in the `tools` option passed into that function. The field is specific to the TypeScript Claude Agent SDK, v0.3.301 or later. Below, `weatherServer` is the object returned by `createSdkMcpServer()`.

```typescript
mcpServers: {
  weather: {
    ...weatherServer,
    tools: [{ name: "get_temperature", permission_policy: "always_ask" as const }]
  }
}
```